Calling `finalMessage()` replaces any hand-written promise around a Claude API stream in the Anthropic TypeScript SDK. The method deals with all completion, error and abort states internally. For that reason, `.on()` event listeners should not be wrapped in `new Promise()` as a way of waiting for the result. Listeners can still be attached for display, while the waiting is left to `finalMessage()`:

```typescript
const stream = client.messages.stream({
  model: "claude-opus-5-6",
  max_tokens: 64000,
  messages: [{ role: "user", content: "Draft a toast" }],
});

stream.on("text", (delta) => process.stdout.write(delta));
const message = await stream.finalMessage();
```